PHP LSP, the Claude Code plugin that integrates the Intelephense PHP language server, provides four capabilities that its listing says work "out of the box": hover information, code formatting, syntax highlighting and advanced type support. These sit alongside the plugin's other features for `.php` files, such as code completion and real-time diagnostics.